**A warning instead of a removal**

You deleted `deployments/nightly.md` from your repository and reapplied with the `ant` CLI's `ant apply` command (1.30.0 or later). The output showed a warning, and the Claude API deployment is still there. That result is expected, since deleting a file never removes its resource by itself. Removal has to be requested explicitly. For a deployment the outcome is an archive, as it is for every kind except skills, which get deleted. The flag that makes the request is `--prune`.